Usability is the second of five dimensions in the framework that the design-critique skill uses to review designs. The skill is part of Anthropic's Design plugin in the repository anthropics/knowledge-work-plugins. Four questions make up this check: whether the user can accomplish their goal, whether the navigation is intuitive, whether interactive elements are obvious, and whether the design contains unnecessary steps.